**My plan was to reuse the EFS bucket as a prompt log for debugging our Claude app. What exactly lands in there?**

The bucket receives Sealed Safety Data, and it won't work as a debugging log. With Enterprise Frontier Safeguards (EFS), the beta Zero Data Retention offering for eligible organizations using Claude's most capable models, Sealed Safety Data consists of three things: prompts, responses, and model reasoning. All of it is encrypted in Anthropic's format.

Your team can't read that data, even though the bucket sits in your own cloud account. Owning the storage determines where the data lives, but it doesn't give your engineers a readable copy of the prompts, the responses, or the reasoning.